Only one value needs to change. The veterinary appointment assistant that Lucía maintains was given a new workspace in the Claude Console, and her saved `ant` CLI sign-in named `other-ws` still records the previous one. She has been considering `ant auth logout --all` and a fresh start, but that clears every profile (the CLI's term for a saved sign-in), including its organization and workspace settings.

`ant profile set` is the narrower tool. It edits one key of a profile, taking the key and then the value as arguments, while `--profile` names the profile to change:

```bash
ant profile set workspace_id wrkspc_01... --profile other-ws
```

Here `workspace_id` is the key and the `wrkspc_01...` ID is the value. For this key, the edit does not rebind credentials that were already issued. Lucía follows it with `ant auth login --profile other-ws` to get a token for the new workspace.